A case-insensitive database query can return an account whose address merely resembles the one you searched for, and trusting that row could sign someone in to a stranger's account. For this reason, an app that uses the Sign in with Claude beta handles an unfamiliar `sub` (the per-app user identifier in the ID token) in two stages. It first queries accounts by the token's `email` claim without regard to case. It then checks every address that comes back against the claim in application code. This is the email comparison part of Step 5, where the account is created or linked.